**A scratchpad for thinking before answering**

Brainstorming 3 different product recommendations inside a `<scratchpad>`, each with a brief rationale and each based on the customer's transaction history, is the instruction given to Claude in one of Anthropic's example templates from May 20, 2024. The step gives Claude room to gather its thoughts before it answers, which according to Anthropic leads to more thorough, well-reasoned responses to complex queries. The practice is called chain-of-thought reasoning, and it appears in templates created by the prompt generator in the Anthropic Console.